A computer science instructor sets up Claude Code in VS Code on a new laptop and finds that the panel looks different from the screenshots in his course handouts. He would like the earlier appearance back until the term ends.

What he sees is the panel's new look. In Claude Code 2.1.339 (December 7, 2026), new installs of the VS Code extension were changed to start in it. His laptop had a fresh install, so it opened that way.

To go back, he turns off this option in the settings:

```
claudeCode.newLook
```

With it off, the panel returns to the old look. The change was about new installs, so students who install the extension for the first time will also begin in the new look and can turn off the same setting to match his handouts.